Eligible for zero data retention (ZDR) but not eligible for HIPAA: that split describes the Claude Platform toolset that reads page structure, clicks elements, and captures screenshots in a browser operated by the developer's own application. The ZDR side comes with a qualifier, since Covered Models are subject to restrictions. The HIPAA side is a plain exclusion from HIPAA readiness. The feature with this pair of statuses is the browser use tool, which a Messages API request declares with the type `browser_toolset_20260801`.